**Q: My loop over `query()` in the Python Agent SDK handles assistant replies and the final result. Is that everything that can come out?**

No. `query()` returns an `AsyncIterator[Message]`, and `Message` is the Python Agent SDK's union of all possible messages. It has seven members:

```python
Message = (
    UserMessage
    | AssistantMessage
    | SystemMessage
    | ResultMessage
    | StreamEvent
    | RateLimitEvent
    | ConversationResetMessage
)
```

Your loop covers `AssistantMessage` (a response made of content blocks) and `ResultMessage` (the final message with cost and usage information). That leaves `UserMessage` for user input, `SystemMessage` for system messages with metadata, and `StreamEvent`, `RateLimitEvent` and `ConversationResetMessage`. Check which type you have before reading fields, because the types don't all have the same ones.